On a computer that several people share, one standard OS account can't read the files that Claude Desktop on third-party (3P) stores for another account, although an administrator of that machine can. The restriction comes from the file permissions on the folder that holds the app's local data, called the application-data directory. How those permissions are set depends on the platform: Windows applies the permissions of the user's profile, while on macOS and Linux the app makes the directory owner-only when creating it.